While tidying up workflow files, Marcus, a lead at a mobile app agency, trimmed permissions he didn't recognize. Since then, the job that lets Claude answer pull request comments through AWS fails with an authentication error.

He should check whether `id-token: write` survived the cleanup. When Claude Code GitHub Actions runs through Amazon Bedrock, Google Cloud's Agent Platform, or Microsoft Foundry, the workflow signs in with an OpenID Connect (OIDC) token that the cloud provider exchanges for credentials. GitHub requires the `id-token: write` permission to issue that token. The permissions block in the example workflows for all three providers reads:

```yaml
permissions:
  contents: write
  pull-requests: write
  issues: write
  id-token: write
```

Marcus restores the last line, mentions `@claude` in a comment, and watches the Actions tab. If authentication still fails, he checks the trust configuration's repository condition and the workflow's secret names.